The Claude for Financial Advisors security and compliance webinar that Anthropic scheduled for October 20, 2026 listed oversight and diligence topics on its agenda. Attendees were to learn which audit, logging and supervision options were available at that time. The session was also to explain how protections differ by plan and what documentation a firm could use for its vendor diligence review.